Not every Model Context Protocol (MCP) server sends notifications about its resources. One may report only changes to the resource list (`listChanged`), another only updates to specific resources (`subscribe`), and some do both. Version 2026-07-28 allows each of these combinations, and it also allows a server to offer neither. In that last case the server may drop both fields while still declaring the `resources` capability, which leaves this minimal form:

```json
{"capabilities": {"resources": {}}}
```